**Q: I send the same 50KB document to Claude with every question. What's the least-effort way to stop paying full price for it each time?**

Use automatic prompt caching, the simplest caching option on the Claude API. Prompt caching lets later requests reuse repeated context at a lower price. In the Python SDK, add `cache_control={"type": "ephemeral"}` as a top-level argument of `client.messages.create(...)`, at the same level as `model` and `system`:

```python
response = client.messages.create(
    model="claude-opus-5-6",
    max_tokens=16000,
    cache_control={"type": "ephemeral"},
    system=large_document_text,  # e.g., 50KB of context
    messages=[{"role": "user", "content": "Summarize the key points"}]
)
```

Here `large_document_text` holds your document. You don't have to pick the block yourself, because the API caches the last cacheable block. The saving begins with subsequent requests, since the first one isn't discounted.